**Q: We skipped saving scopes when users authorized our Zoom app. I figured we could call some API later and ask what a user's token is allowed to do. Will that work?**

It won't, according to the Authorization Patterns reference in the Zoom plugin for Claude. Zoom OAuth scopes are returned during the OAuth token exchange, not from API calls, and for User OAuth tokens they cannot be retrieved from an opaque access token. Your app must store the `scope` value in its database alongside the token when it receives it. The reference's example `getTokenInfo` function, which looks up a token's scopes, throws an error for such tokens:

```javascript
throw new Error(
  'User OAuth token scopes must be stored during token exchange. ' +
  'Cannot retrieve scopes from an opaque access token.'
);
```